The Delete Organization Webhook Endpoint method of the Claude API, which is in beta, responds to a successful call with HTTP 200 and a JSON body of this shape, shown with placeholder ID values:

```json
{
  "id": "id",
  "type": "webhook_endpoint_deleted",
  "webhook_endpoint_id": "webhook_endpoint_id"
}
```

Here `type` is always `webhook_endpoint_deleted`, and `webhook_endpoint_id` identifies the deleted endpoint. The `id` field always repeats that value and is deprecated.